**Filtering on a tag we haven't set up yet**

*We plan to introduce an `environment` project tag next sprint. If I ship the Usage and Cost Analytics API reports first, what comes back?*

The result depends on whether the filter carries a value. For a key your organization hasn't created, a filter with a value matches no usage at all:

```
tags[claude_project][environment][]=production
```

An empty entry on that same key does the opposite and matches all usage:

```
tags[claude_project][environment][]=
```

So until the key exists, a "production" report will have nothing in it, and a "missing environment" report will include everything. A misspelled key behaves the same way, though a difference in case alone isn't a misspelling. Project tag filters are in beta, under the header `analytics-usage-cost-2026-08-24`.